A leaked agent identity signing key can reappear in the published key set of a self-hosted Claude Managed Agents deployment when an upgrade is rolled back. The earlier release boots from its own Compose directory or values files, which may contain or refer to a prior key. Where they do, swap in the current key and its files before rolling back, and update the old list to agree with the current settings. That list is `published_key_files`.